When a developer's Claude Code follows only some of the Enterprise Admin Console settings of a Claude Desktop third-party (3P) organization, or none of them, an outdated install is one possible cause. The version requirement covers both the terminal tool and the VS Code extension, which needs the same version. Organizations using in-app Google, Workforce Identity, or Entra ID sign-in need a newer release than the baseline and should have in-app sign-in prepared before developers update. The baseline itself is Claude Code 2.1.336 or later.